**My MCP server's credentials are stored in a vault. How does a Claude Managed Agents session get to use them?**

List the vault's ID in the `vault_ids` array when you create the session with `POST /v1/sessions`. The vault should contain credentials for the MCP server URL that the agent declared in its `mcp_servers` array. With cURL and the Managed Agents beta header, the request looks like this:

```bash
curl -X POST https://api.anthropic.com/v1/sessions \
  -H "Content-Type: application/json" \
  -H "x-api-key: $ANTHROPIC_API_KEY" \
  -H "anthropic-version: 2026-10-21" \
  -H "anthropic-beta: managed-agents-2026-04-01" \
  -d '{
    "agent": "agent_abc123",
    "environment_id": "env_abc123",
    "async_tools": { "type": "enabled" },
    "vault_ids": ["vlt_abc123"]
  }'
```

Here `agent_abc123` is the existing agent that declared the server, and `vlt_abc123` is the vault. Even a single vault ID is written inside an array.